**Header values in the Delete a Memory Store example (Amazon Bedrock)**

Delete a Memory Store, a beta endpoint of the Claude API on Amazon Bedrock, comes with an example curl request that sets both of its optional headers. `anthropic-version` is given the value `2026-10-21`, and `anthropic-beta` is given `managed-agents-2026-04-01`:

```bash
-H 'anthropic-version: 2026-10-21' \
-H 'anthropic-beta: managed-agents-2026-04-01' \
```

These lines are part of a DELETE call to `/anthropic/v1/memory_stores/{memory_store_id}`, which removes the store with no way to undo it.